**MEMORY.md over limit in Claude Code. Fix?**

Have Claude rewrite it. `MEMORY.md` is the auto memory index, and only its first 200 lines or 25KB, whichever comes first, load at the start of a session. The over-limit error already instructs Claude to shorten the file, so you can let it proceed, or ask for the rewrite yourself. The rewrite involves three changes:

- Keep each entry to one line.
- Move detail out of the index and into topic files.
- Merge stale entries or drop them.

Trimming the index by hand is also an option. Until the file is back under the limits, whatever sits past the cutoff is dropped each time the index is read.